Querying Prometheus metrics or Loki logs, creating or patching a dashboard, managing contact points and deep-linking to a specific panel can all be done through natural language in Claude Code. Without leaving the editor, the user can also manage dashboards, datasources, alerting rules, incidents and on-call schedules. The Claude marketplace plugin that provides these abilities is Grafana (self-hosted).